After a merger, a travel company's engineer prepares an Amazon S3 bucket for an itinerary-drafting tool built on Claude. Activation fails with one entry in `error.details.failed_checks`, whose `check` is `already_registered`. She is puzzled, since her own Anthropic organization never registered the bucket before.

The check looks beyond her organization. For S3 External Storage, the bucket registered through the Claude Admin API for customer-owned storage with Enterprise Frontier Safeguards (beta), a single `already_registered` object has two possible meanings. Another Anthropic organization has used part of this setup, or the bucket name is in use in a different AWS account.

A deleted organization can matter as well, because its External Storage can still count as such a use. She therefore asks whether the acquired company's old Anthropic organization, since deleted, ever used this AWS account, which determines the fix to try first.